A standard code often reveals the state, which spares the teacher a question. An uploaded lesson citing TEKS 113.xx points to Texas, one citing the MA Curriculum Framework to Massachusetts, and one citing California HSS/CCSS to California. Claude is instructed to store that state without asking, after reading the file first and while confirming its grade, subject area, standard, objective and structure. The `k12-lesson-differentiation` skill in anthropics/k12-teacher-skills labels this upload case Scenario B for social studies.